How many Skills can be active together while selection stays reliable? An organization answers by measurement: it adds Skills, runs its evaluation suite to check recall accuracy, and stops when results get worse. The cause of the decline is that every Skill's name and description contend for attention in the system prompt, so Claude might overlook a relevant Skill or fail to pick the right one. In enterprise use of Agent Skills, this constraint is called recall limits.